**Why the deepest helper stopped handing off work**

Tomasz is migrating an old monorepo with Claude Code, letting helpers split the job among further helpers. He notices that the deepest ones never split anything, and that one of them tried and got an error.

Both behaviors come from the nesting depth limit for subagents, the assistants Claude delegates tasks to. The default limit is three layers below the main conversation. At that limit Claude Code withholds the `Agent` tool, which spawns subagents, so a subagent there does its delegated work itself and returns one summary. A fork, the kind of subagent that inherits its tool list and doesn't start from a fresh context, is the exception. A fork at the limit still lists `Agent` among its tools, but calling it returns an error and spawns nothing. That explains the error Tomasz saw.